**Recovering the old Sentry example code from claude-cookbooks**

If you need the Sentry × Claude Managed Agents code as it last existed in anthropics/claude-cookbooks, before the example relocated to the claude-quickstarts repository, it remains reachable through the cookbooks repository's history. Look in the `managed_agents/sentry` directory at the commit whose full hash is `a97b9a2dc300635f0c26b5e05d0b54bbe0279ee5`. In short form, that final cookbooks version is identified as commit `a97b9a2`.